**Half my Claude agent's tools look things up, and the other half create tickets and send emails. The gaps between model calls are long. What can I safely speed up?**

Start with the lookups. On the Claude API, time lost to slow tools between calls is cut by running independent read-only calls concurrently, starting each one as it finishes streaming, caching repeated calls and adding timeouts. A custom tool that takes minutes is a case for async tools, and their output must be handled safely.

Your ticket and email tools have side effects, so skip these changes for them or apply them with care. The same caution covers tools that must run in a required order. Near-instant tools can be left alone too.